`anthropic.NewUserMessage` can take a document block and a text block together, so a PDF and the instruction about it reach the Claude API in one user turn. In this Anthropic Go SDK example, the document block comes first and the text block follows it. The variable `b64` is the PDF encoded as a base64 string.

```go
msg := anthropic.NewUserMessage(
    anthropic.NewDocumentBlock(anthropic.Base64PDFSourceParam{Data: b64}),
    anthropic.NewTextBlock("Summarize this document"),
)
```